`npx @modelcontextprotocol/inspector` launches the MCP inspector, a tool that can guide a developer through obtaining an OAuth access token for testing purposes. Node.js must be installed on the machine.

```bash
npx @modelcontextprotocol/inspector
```

The flow ends with an `access_token` value. That value gets pasted into the `authorization_token` field of the server configuration used by the MCP connector (beta), the Claude Messages API feature for calling tools on remote Model Context Protocol (MCP) servers.